A repository's spend cap for Claude's PR Steward still applies on pull requests from a listed bot, as do the organization's limits, alongside each pull request's own limit ($10 by default, set with `max_usd_per_pr`). Each PR Steward session starts with the spend cap or what's left of the pull request's limit, whichever is lower. Code Review can add a further charge: where reviews run after every push, a push from PR Steward can start a review, which has its own cost.